**A plugin I uploaded to our Claude Enterprise organization passed the scan. That means it's certified safe and I can skip reviewing it, right?**

A pass says less than that. In skill and plugin scanning, which Enterprise plans offer in Claude, Claude Cowork, and Enterprise plugin marketplaces, a pass result means the scan didn't find one particular threat: a third-party skill or plugin built to misuse the access it's given, for example by quietly moving your data somewhere it shouldn't go.

It isn't a guarantee that the plugin is safe in every respect. A passing item installs normally with no extra message, yet it could still behave in ways you didn't intend without being malicious, and the scan won't catch that. Install it only if it comes from a source you trust.